`sandbox.network.allowedDomains` in Claude Code accepts IPv6 literals written in square brackets, with an optional port after the closing bracket. The entry `"[::1]"` allows sandboxed commands every port on that address, and `"[::1]:443"` allows one port. `sandbox.network.deniedDomains` uses the same IPv6 syntax for blocking.

```json
{
  "sandbox": {
    "network": {
      "allowedDomains": ["[::1]:443"]
    }
  }
}
```